**The driver's request hook with a hosted browser**

The request hook in your driver, the code that operates the browser for the beta browser toolset in the Claude Python and TypeScript SDKs, is your only check on the browser's requests when the browser is hosted. A hosted browser's provider controls egress (outbound connections) and host isolation, and your own egress policy does not apply there. Find out what the browser's network can reach.